Customer-owned storage is the part of Enterprise Frontier Safeguards (EFS) that keeps Sealed Safety Data in the organization's own cloud account. It is a bucket that receives prompts, responses, and model reasoning, encrypted in Anthropic's format. The organization's team can't read this data, even though the bucket is theirs. EFS is in beta, provides Zero Data Retention to eligible organizations using Claude's most capable models, and requires such a bucket.